**`SubscriptionsListenRequest` over HTTP**

`SubscriptionsListenRequest` is the request type for the `subscriptions/listen` method in SEP-2575, a Final Model Context Protocol (MCP) proposal created 2025-06-18. Over HTTP, the client sends it with `POST`. The server replies with an open SSE (Server-Sent Events) stream whose header is `Content-Type: text/event-stream`. The first JSON-RPC message on that stream MUST be a `SubscriptionsAcknowledgedNotification`, whose method is `notifications/subscriptions/acknowledged` and which confirms that the subscription is established. SEP-2575 is kept as a historical record, so the current MCP specification remains the authority on requirements.